**How long Claude's AWS credentials last**

One hour is the lifetime of the temporary credentials Claude receives each time it signs in to your IAM role. That is AWS's default; Claude requests nothing different, and changing the role's maximum session duration leaves it at 1 hour. During that time Claude acts with the role's permissions, so attach a least-privilege policy covering only its intended work. Verifying the connection succeeds even without permissions. These rules apply to the AWS role connection in Claude Tag.